Consistency was the main way autonomous agents failed before today's frontier models, according to Scott Wu, CEO of Devin maker Cognition. Some trajectories worked, he said in a Q&A with Anthropic, but quality fell over long contexts and variance ran high, which left agents too unreliable to trust on their own. An agent must hold its focus across long horizons, and Wu said much of Cognition's engineering goes into noticing when one strays and steering it back, a practice called trajectory monitoring.